Workspace routing for a platform offering Enterprise Frontier Safeguards (EFS) on Claude Platform assigns each customer request to one of four workspaces. The workspace with EFS on takes requests for customers whose bucket the platform holds. A customer's linked workspace takes them when that customer holds their own bucket. The workspace for ZDR traffic serves customers who get zero data retention (ZDR) instead of EFS, and the workspace without EFS serves customers who have neither EFS nor ZDR.